**Q: Am I right that adding a workspace to a federation rule and seeing which workspaces the rule has both go through one URL?**

Yes. Anthropic's beta Organization API uses one path for both, and the HTTP method selects the action. A `POST` is Add Federation Rule Workspace, which adds a workspace to the rule, and a `GET` is List Federation Rule Workspaces, which lists the rule's workspaces:

```
POST /v1/organizations/federation_rules/{federation_rule_id}/workspaces
GET /v1/organizations/federation_rules/{federation_rule_id}/workspaces
```

An Admin API key won't work for either call. Both require an OAuth access token with the `org:admin` scope, which comes from running `ant auth login --scope org:admin` or from a workload identity federation rule.